A feature that once cost a sprint may take an afternoon with agentic coding, so the expense of engineering time does not restrain a product's scope as it used to. Every extra edge case or workflow can be justified individually and is easy to build. The product still spreads past its original boundaries, and the founder may lose direction and momentum as it does. Anthropic's Founder's Playbook, a guide to building an AI-native startup, names this pattern "zero-friction scope creep."